After connecting his school network's Google login to Claude, Tobias notices that many staff still sign in by email. Reminder messages haven't changed the habit, and he wants everyone on the company login.

Setting up single sign-on (SSO) doesn't make it mandatory; requiring it is a separate choice. On the **Organization and access** page, under **Authentication**, there are two toggles: **Require SSO for Claude** and **Require SSO for Console**. Tobias can turn on either one or both. SSO is available for Team plans, Enterprise plans and Claude Console organizations, and setting it up takes an Owner or Primary Owner (Team or Enterprise) or an Admin (Console).

Before switching a toggle on, he should review what happens to existing users when SSO is enabled. Anyone not correctly assigned to the Anthropic app in the Identity Provider might be unable to log in afterward.